# Reading a debug log from a streamed browser use run

Below is an application's own log, from an imagined run that streamed a `claude-opus-5-6` response with the browser use tool (`browser_toolset_20260801`) enabled. The follow-up request was rejected. Find out why.

```text
01 block toolu_A name=left_click toolset_name=browser
02 input {"target": {"type": "ref", "ref": "ref_3"}}
03 started left_click
04 block toolu_B name=type toolset_name=browser
05 input {"text": "install"}
06 turn finished, stop_reason=tool_use
07 sent results: toolu_A
08 request rejected
```

**Lines 1, 2, 4 and 5 are healthy.** The operation is identified by `name` together with the `browser` tag in `toolset_name`. Each `input` contains only that member's parameters, and the absence of an `action` field is expected. Each input also shows up on one line because streaming delivers it complete in a single `input_json_delta`, not in pieces.

**Line 3 is premature.** A complete input does not mean a complete turn. The application should hold off until line 6 before running anything.

**Line 7 is the cause.** The code treated the first block as the only one. A turn can contain one call or a batch action of several, so the executor (the code that drives the browser) must iterate every `tool_use` block in `response.content` and run them sequentially, since typing `install` depends on the click before it. Here `toolu_B` went unanswered, and an unanswered call makes the API refuse the next request.

**The repair.** Wait for the turn to end, run `toolu_A` and then `toolu_B`, and send one `user` message containing two `tool_result` blocks. Each must match its call by `tool_use_id` and echo `"toolset_name": "browser"`.